An OAuth access token that keeps working after its workload identity federation rule was archived is expected behavior in the Claude API. Tokens minted before the archive stay valid up to their expiry, while any new token exchange through the rule is stopped at once. Anyone who archives a rule to shut off access should account for those outstanding tokens. The call with this effect is the beta Archive Federation Rule endpoint, `POST /v1/organizations/federation_rules/{federation_rule_id}/archive`.